# Office hours: "Should I hand my Claude agent all 500 tools?"

**Developer:** My Claude Sonnet 5 agent mostly uses two tools, but I have hundreds of MCP definitions. Caching is on, so does loading them matter?

**Mentor:** It does. On August 19, 2026, Anthropic ran a 20-issue triage job on Claude Sonnet 5 with caching on. With everything loaded, a run went from $0.55 at 7 tools to $1.02 at 502. No catalog tool was ever called, so that near-doubling is the price of carrying unused definitions.

**Developer:** What's the alternative?

**Mentor:** Leave your core tools loaded, mark the added definitions `defer_loading`, and put them behind tool search. That setup cost $0.55 to $0.56 at every size tested (7, 17, 52, 102, 252 and 502 tools), about 45% below full loading at 502.

**Developer:** Did labeling suffer?

**Mentor:** Every run, loaded or deferred, matched the gold labels exactly on 15 to 18 of 20 issues. The catalog was real definitions from public MCP servers, three runs per configuration. Note the limit: no run called tool search or a deferred tool, so finding a hidden tool was not exercised.

**Developer:** I attach GitHub through the MCP connector. Can I defer that too?

**Mentor:** Yes. In a separate measurement on the same model and date, deferring a public GitHub MCP server's toolset took a run from $0.70 to $0.56, or 20% less, and both arms scored 17, 16 and 16. Behavior differed, though. Those requests had no tool search tool; each loaded run called `issue_read` 3 or 4 times, while the deferred runs never called any of the server's tools.